An engineer sees `tools_changed` from Claude API cache diagnostics, fixes the tool ordering, reruns the conversation, and now gets `messages_changed`. The history problem was not necessarily introduced by the fix. It may have existed all along, concealed behind the earlier difference in `tools`. Each response describes just the first point at which the new request departs from the previous one, so several faults come to light one at a time through `cache_miss_reason`, beginning with the earliest.